**Reference briefing: the twelve tools of the Polly plugin for Claude**

Polly, found in the Claude marketplace at claude.com/marketplace/plugins/polly, lets people make polls, surveys, standups, Q&A and more while staying in Claude. It is presented as a way of bringing team engagement and participation workflows directly into Claude. Its marketplace listing names twelve tools, which are the individual operations that the plugin provides. The grouping below follows the wording of the names.

| Pattern in the name | Tools |
|---|---|
| Ends in `_draft` | `cancel_draft`, `get_draft` |
| Ends in `_polly` | `close_polly`, `create_polly`, `draft_polly`, `get_polly`, `reopen_polly`, `update_polly` |
| Other endings | `get_polly_results`, `list_pollys`, `search_templates`, `send_reminder` |

Two tools fall in the first row, six in the second and four in the third. The plural in `list_pollys` is spelled "pollys". Three names begin with `get_`: `get_draft`, `get_polly` and `get_polly_results`.

Apart from the tool names, the listing states in prose what the plugin can do with a team's input. Polly can retrieve responses and results. It can summarize feedback and identify themes in it. It can also turn what the team said into what the listing calls "clear insights and next steps". Help is offered at the preparation stage as well, since the plugin can assist in drafting questions, activities and engagement formats.